**Troubleshooting a competitor comparison built with Claude Cowork**

These entries cover a task in which Claude Cowork compares a competitor's materials with your product and produces a PowerPoint sales deck and an Excel feature matrix.

**The draft lists features but takes no side.**
Check whether the prompt asked for a verdict. Request "where we win, where they win, and where it's a draw," which obliges every row to carry a position.

**The "where we win" rows sound like the competitor wrote them.**
Add your own positioning doc to the sources. With it included, those rows use your language in place of the competitor's framing.

**Sales worries that the deck won't hold up in front of a customer.**
Base the comparison on the competitor's public pricing pages and datasheets. Those are the materials that prospects see, which is what makes the deck defensible.

**The wins and losses don't speak to the buyer in the deal.**
State the audience in the prompt, for instance "for a mid-market ops lead" or "for an enterprise security buyer." The framing then follows that buyer's concerns.

**The slides look and read nothing like your earlier comparisons.**
Drop last quarter's deck into the working folder, the folder on your machine that Claude reads from. Claude treats it as the template and matches its slide structure and tone.

**A scheduled monthly refresh couldn't reach your files.**
A scheduled task, set up by asking Claude or through Scheduled in the sidebar, can use a folder on your computer only while the machine is on and awake and the Claude desktop app is open. Keep the computer in that state when the run is due.